**Q: What does it look like when an eval's grader has drifted away from its prompt, and how would I catch it?**

The audit checklist in Anthropic's eval-audit-and-sweep skill calls this check prompt-grader agreement. It tells Claude to read a few prompt/grader pairs side by side and confirm that the grader rewards what the prompt asks for. Two common drifts are named. In one, the prompt says "reach at least threshold X" while the grader passes only on strictly exceeding X. In the other, the prompt asks for an explanation while the grader checks only the final number. Beyond mismeasuring, the checklist says, such drift penalises models that follow the instructions and rewards models that ignore them.